Managed settings give an administrator a way to install an organization's Claude Code mods for the entire organization. A mod is a Claude Code plugin whose hooks module runs when events happen. This route fits organization-wide distribution, whereas sending a directory or `.zip` suits a few people and a marketplace of your own suits a team.